**Q: Security review time. People sign in to our self-hosted Claude Managed Agents 0.17.0 server with Google, and an internal service blocks certain agent tokens by their `sub` claim. Does 0.20.0 touch either of those?**

Both need work when you upgrade from 0.17.0 or earlier.

Google is an issuer that other organizations share, as is GitHub Actions. With a shared issuer, you must limit who gets a role. Otherwise your server might not start, or strangers might be able to sign in.

Your internal service verifies agent tokens, so its rules have to be updated for the new claims. If they aren't, a deny rule on `sub` lets tokens through, which means the block that you depend on stops doing its job.